**Four misreadings of cache diagnostics output**

Claude API cache diagnostics compares a request with an earlier one, named in `diagnostics.previous_message_id`, to explain prompt cache misses. These mistakes come up when developers interpret the result in the Python SDK, where `r2` is a response to a turn that passed a previous response `id`.

**"`r2.diagnostics` is `None`, so the cache hit."** A `None` value says that no divergence was detected. The comparison examines how the two requests are structured and does not depend on whether the cache was actually read. To learn about the hit itself, look at `usage.cache_read_input_tokens` and read the two values together.

**"The object exists, so a reason exists."** An object whose `cache_miss_reason` is `None` signals a comparison that is still pending. Test both levels before touching `.type`:

```python
diagnostics = r2.diagnostics
if diagnostics is None:
    print("No divergence detected.")
elif diagnostics.cache_miss_reason is None:
    print("Comparison still pending.")
else:
    print(diagnostics.cache_miss_reason.type)
```

**"The usage counter is enough."** An application without diagnostics sees a miss only as `usage.cache_read_input_tokens` going to zero. The counter reveals that reads stopped and gives no hint of which part of the request changed.

**"When streaming, the result comes at the end."** The complete `diagnostics` field is delivered on the `message_start` event. Code that handles events directly should look there. With the Python helper, pass `diagnostics={"previous_message_id": r1.id}` (where `r1` is the previous response) to `client.beta.messages.stream(...)`, then read `.diagnostics` on the message that `stream.get_final_message()` returns and apply the same three-way check.